**I assumed the only way to learn my prompt's size was to send it to Claude and look at the usage afterward. Can I check first? I'm using Python.**

You can. The Anthropic Python SDK has a separate method, `client.messages.count_tokens()`, for counting tokens before you make the request. Pass it the model and the messages, then read `input_tokens` on the object that comes back:

```python
from anthropic import Anthropic

client = Anthropic()

count = client.messages.count_tokens(
    model="claude-opus-5-6",
    messages=[{"role": "user", "content": "Hello, world"}],
)
print(count.input_tokens)  # 10
```

The approach you described still has its place: the `usage` property on a response from `client.messages.create()` reports the exact usage once the request has completed.